Which editor you use decides which Claude Code IDE extension applies. Someone coding in PyCharm, WebStorm, IntelliJ, or another IDE from that family gets selection sharing, a diff viewer, and a terminal session from the JetBrains extension. A person who wants to stay in VS Code and not jump out to a separate terminal gets file context, inline diffs, and an integrated terminal from the VS Code extension.